**Q: Some of my tools are async in the Claude Messages API and deliver their results several turns after the call. Won't those delayed results wreck my prompt cache every time they arrive?**

Usually not. Prompt caching is supported with async tools. A result that arrives after the conversation has moved on is called a late result, and it goes at the end of `messages`. Because it is appended after the content that is already cached, it usually changes nothing in that cached content.

A few situations do affect the cache. They include an empty or omitted response just before the late result, a response that ends at a `compaction` block, adding the wait tool partway through, tool result clearing, and a wait that lasts longer than the cache's lifetime.